**Any conventions for naming XML tags in Claude prompts? And should they stay flat? I assumed nesting would confuse the model.**

Nesting is recommended whenever the content has a natural hierarchy. A set of documents is the typical case: the whole collection goes inside `<documents>`, and each item goes inside `<document index="n">`, where n is its number.

```xml
<documents>
  <document index="1">...</document>
  <document index="2">...</document>
</documents>
```

On naming, there are two practices to follow. Make tag names descriptive, so that the name says what the content is, and keep them consistent across your prompts. If one prompt wraps background material in `<context>`, use `<context>` for that material in your other prompts as well. Both practices are general guidance for current Claude models, including Claude 4.6 and later models and Claude Haiku 4.5.